`anthropic-beta: files-api-2025-04-14` is the beta header of the Claude Files API, and it is no longer needed because the Files API is out of beta. Migrating off it is optional. Requests that still send the header keep working and keep returning the beta response shapes, so an existing integration continues to run until you change it.